**Added hosts to the allowlist, still getting a 400 from the Claude API**

Managed Agents, `limited` cloud sandbox. The error talks about restricted network access, so I assumed a hostname was missing. Which one do I add?

**Answer:** None will help. In Claude Managed Agents (beta), the 400 and 403 sandbox-restriction errors, such as the one starting `Requests sent from a sandbox with restricted network access are not allowed to use this endpoint.`, are returned by the Claude API itself. Extending the environment's list of permitted hostnames leaves them unchanged. That list is `allowed_hosts`, spelled `allowedHosts` in Java and PHP and `AllowedHosts` in C# and Go. What resolves the error is making the call from somewhere outside the `limited` sandbox.